# A conversation about two projects and Claude API user profiles

Two engineers were sorting out which of their company's projects needed user profiles, the Claude API feature that lets Anthropic tell customers' traffic apart.

"The first project summarizes our own meeting notes," Priya said. "Employees use it and nobody else."

"Ask who the requests are for," Tomás replied. "If our company were the only one using Claude, we wouldn't need user profiles. That tool alone gives us no reason to add them."

"The second is the gateway where outside developers pay us for API access."

"Those developers are end customers. The term covers any customer who uses Claude through our product or platform. Reselling access is one case, and app users talking to a support chatbot would be another."

Priya asked what would happen if they launched the gateway without profiles.

"Then the usage of a single developer could lead to a restriction or a ban on our whole organization," Tomás said. "With a profile for each developer, it can apply to that developer's profile instead."

"Suppose we use Claude through a cloud platform for the gateway. The product team has also mentioned offering zero data retention, ZDR, to the developers."

"There is separate guidance on using user profiles on a cloud platform, and we should start with that. As for ZDR, we can't assume it's possible there. When you use Claude through a cloud platform and plan to offer ZDR to end customers, the first move is to ask your account team whether you can."

Priya added the question to her list for the account team and scheduled profile work for the gateway.